Rafael is an analyst who follows drug development. A colleague asks him how likely a particular registered study is to succeed, and he knows that a bare percentage will not be enough: the colleague will ask where it came from.

The Clinical Trial Forecast skill is designed for that question. Listed in the Life Sciences Marketplace for Claude Code (GitHub repository anthropics/life-sciences), it estimates the probability that a registered clinical trial meets its goal. Along with the estimate it provides a cited report and the simulation model behind the number, so Rafael has both references and a model to show.

Two practical details matter. The skill runs in Claude Science, and its plugin ID is `clinical-trial-forecast@life-sciences`. Rafael can find further information in the skill's own README, at `clinical-trial-forecast/README.md` in the anthropics/life-sciences repository.